**Claude Code Security and Claude Security: A Comparison of Two Release Stages**

Anthropic's vulnerability-scanning product has appeared under two names, each tied to a stage of its release. It began as a research preview called Claude Code Security and moved to a public beta called Claude Security.

| | Earlier stage | Later stage |
|---|---|---|
| Name | Claude Code Security | Claude Security |
| Release type | Research preview | Public beta |
| Availability | Limited | All Claude Enterprise customers |
| Timing | Before the public beta | Announced April 30, 2026 |

**The name.** The word "Code" was part of the name during the research preview. When Anthropic announced the public beta on April 30, 2026, the product was called Claude Security. A reference to Claude Code Security points to the preview period of the same product.

**The reach.** The research preview was limited. The public beta widened access to every Claude Enterprise organization. "Public" in this case is bounded by account type, because the beta is for Enterprise.

**The activation.** In the public beta, admins turn Claude Security on in the admin console. Being a Claude Enterprise customer makes an organization eligible, and an admin enables the product.

Consider an engineer at a Claude Enterprise organization who heard of Claude Code Security during its limited preview. From April 30, 2026, that engineer would look for the product under the name Claude Security and would ask an admin to turn it on in the admin console.